Before he sits down to link Vercel with Claude, an engineering manager named Oskar messages his team asking what information he should collect. He expects to need a list of hostnames and has started guessing at which Vercel addresses to write down.

The Vercel connect form in Claude Tag asks for less than he expects. It has two fields. "Claude's access token" takes the access token from Vercel, which should be created from a dedicated team member seat and scoped to the team. "Allowed websites" is preset to `api.vercel.com`, so Oskar has no address to look up. He reaches the form through Organization settings > Claude Tag > Claude's connectors by clicking Add and selecting Vercel, and Connect saves it. If this is the first Vercel credential added from that tab, it is on in every workspace and channel once saved.